A freelance developer who builds agents for small manufacturers heard from a client that Claude could now reach tool servers kept on a company's own network. She wanted to know whether this was a finished feature she could switch on that afternoon or something earlier in its life.

The feature is MCP tunnels, which connect Claude to MCP servers inside a private network. Anthropic announced it in the Claude changelog on May 19, 2026, as a research preview, and the entry carried the Beta label. The account type listed was API. It was not something she could simply switch on: the announcement said that access has to be requested. Her answer to the client was that, as of that date, MCP tunnels were a preview for API accounts, and that the first step was to ask for access.